Hoping to scan uploaded recipe documents for discontinued ingredients, a restaurant group's developer opens a request sent to her review service and finds no document text.

She is looking at a file frame from Inference hooks (Claude Enterprise only; file checks are in beta). Its `file` object always includes `content`, which is the file itself or the reason it isn't sent. **Send file content** is off, so `content` reports `not_enabled`. The object also always includes `sensitivity_labels`, what Anthropic found when it looked for labels:

```json
{
  "sensitivity_labels": {
    "type": "found",
    "labels": [
      {
        "type": "mip",
        "label_id": "33333333-3333-3333-3333-333333333333",
        "entra_tenant_id": "44444444-4444-4444-4444-444444444444"
      }
    ]
  },
  "content": {"type": "not_sent", "reason": "not_enabled"}
}
```

A `mip` label is a Microsoft Purview Information Protection label. Her AI security server can read both objects without checking that they exist, but should inspect each `type`. With the setting off, it can judge labels but not the document's text.